# Code review: a weekly active-user count per chat project

The Python script below calls Get Chat Project Usage, a beta Claude API endpoint for Claude Enterprise organizations, over plain HTTP with a `read:analytics` key.

```python
import os, requests

URL = "https://api.anthropic.com/v1/organizations/analytics/apps/chat/projects"
HEADERS = {
    "anthropic-version": "2026-10-21",
    "Authorization": f"Bearer {os.environ['ANTHROPIC_API_KEY']}",
}

users = {}
for day in range(2, 9):
    body = requests.get(URL, headers=HEADERS, params={"date": f"2026-03-{day:02d}"}).json()
    for row in body["data"]:
        pid = row["project_id"]
        users[pid] = users.get(pid, 0) + row["distinct_user_count"]
```

**Daily distinct counts are being added.** Someone who used a project on five days is counted five times. Sending `starting_date` (inclusive) in place of `date` enables rollup mode, which returns one row per project for the whole range. The endpoint sums addable counters across days and does not sum distinct counts where that could double-count. `distinct_user_count` comes back as an exact distinct count over the window.

**Only the first page is read.** `limit` defaults to 100 and accepts 1 to 1000. The script must pass each response's `next_page` cursor back as `page` until `next_page` is null. The cursor is opaque, so it should be passed along unparsed.

```python
params = {"starting_date": "2026-03-02", "ending_date": "2026-03-09", "limit": 1000}
users, conversations = {}, {}
while True:
    body = requests.get(URL, headers=HEADERS, params=params).json()
    for row in body["data"]:
        users[row["project_id"]] = row["distinct_user_count"]
        conversations[row["project_id"]] = row["distinct_conversation_count"]
    if body["next_page"] is None:
        break
    params["page"] = body["next_page"]
```

**Watch for nulls downstream.** The revised code also stores `distinct_conversation_count`, which is null on aggregated rows where no distinct count can be computed. Arithmetic on that dictionary has to handle `None`.